**Q: Speculative prompt caching: what happens when, step by step?**

The pattern, from the Claude Cookbook (May 15, 2025), runs in four steps:

1. The user starts typing, and cache warming begins immediately. Warming means sending the large context to the Claude API ahead of the question so that it gets cached.
2. The user keeps typing while warming completes in the background.
3. The user submits the question.
4. The Claude API generates the response from the warm cache.

In the Python example, the warming call (a helper named `sample_one_token`, which requests one output token) runs as a background task and is awaited before the real request goes out:

```python
cache_task = asyncio.create_task(sample_one_token(client, [initial_message]))
await asyncio.sleep(3)  # Simulate 3 seconds of typing
await cache_task
```